**Counting OAuth routes on a Claude Enterprise MCP tunnel**

*We have exactly 100 routes for MCP servers, and I need one more for an OAuth authorization server. That isn't an MCP server, so it's exempt, isn't it?*

There is no exemption. The maximum of 100 routes on a Claude Enterprise MCP tunnel covers every route, including any for an OAuth authorization server, so yours would be number 101. The damage wouldn't be confined to the new route. Above 100, the stack's tunnel client (the part that connects to the tunnel and receives its requests) can't connect, and none of the stack's routes work. Make room first so that the total, with the authorization server's route included, stays at 100 or below.